**Where should my agent save the report it generates?**

*Running Claude Managed Agents. The agent builds a report, my backend needs it afterwards, and I only want that session's files.*

Have the agent write the report to `/mnt/session/outputs/`. Files written to that directory can be downloaded with the Files API.

To find them without wading through everything else, list files with `scope_id`, which restricts the list to the files of a single session. `scope_id` works under a Managed Agents beta header and is a beta Files feature. In an SDK, that means going through the beta namespace and passing the beta there. In Python, use `client.beta.files` rather than `client.files` and put the Managed Agents beta in `betas`.